**server-types.md in the plugin-dev mcp-integration skill**

The file `server-types.md` is a reference document in the mcp-integration skill of the plugin-dev plugin, which lives in the anthropics/claude-plugins-official GitHub repository. It describes the Model Context Protocol (MCP) server types that Claude Code plugins support and says what each is best for. It recommends stdio for local tools, custom servers and NPM packages. SSE (Server-Sent Events) is its choice for cloud services and OAuth authentication, and HTTP is its choice for token-based auth and stateless interactions.